The phrase "state this to every agent word for word" is the first half of a two-step pattern for dynamic workflows in Claude Managed Agents (beta). A workflow writes prompts for its agents, so a rule that must reach all of them goes in the system prompt together with that phrase. The second half is a check: search the workflow for the rule's words. The API does not return the workflow, so reading it means asking the agent to print it, which is a paid turn and yields the agent's own copy, not a record.